**Q: I already have several actions written for the Claude Agent SDK email agent demo. If the UI state design lands, what changes in the context object they receive?**

One member is added: `uiState`, for reading and writing persistent UI data. In the demo's undated proposal, `ActionContext` keeps everything it had, namely `emailAPI`, `callAgent`, `notify`, `log`, `sendEmail`, `addUserMessage` and `addAssistantMessage`. `callAgent` takes `AgentOptions` and returns `Promise<StructuredOutput>`.

```typescript
interface ActionContext {
  emailAPI: EmailAPI;
  callAgent: (options: AgentOptions) => Promise<StructuredOutput>;
  notify: (message: string) => void;
  log: (message: string, data?: Record<string, unknown>) => void;
  sendEmail: (params: SendEmailParams) => Promise<void>;
  addUserMessage: (content: string) => void;
  addAssistantMessage: (content: string) => void;

  // NEW
  uiState: {
    get<T>(stateId: string): Promise<T | null>;
    set<T>(stateId: string, data: T): Promise<void>;
  };
}
```

The proposal treats UI state as opt-in and says existing actions continue to work.